Keeping credentials out of Terraform's state file and saved plans takes more than `Sensitive`, which conceals a value in plan output but does not stop Terraform from storing it. In the Anthropic Terraform provider, hand-written code that introduces a credential-carrying attribute therefore has to use the write-only pattern. The credential goes in a `<name>_wo` attribute that has `WriteOnly` set, and a sibling attribute, `<name>_wo_version`, indicates when it should be sent again. The requirement appears under the Secrets heading of REVIEW.md in anthropics/terraform-provider-anthropic.